Claude Desktop needs a restart before local Code tab sessions use changed proxy variables from Claude Code's managed settings. After an administrator edits `HTTPS_PROXY`, `HTTP_PROXY`, or `NO_PROXY` in the `env` block, developers take two steps in order: they quit and reopen Claude Desktop, and then they start a new local session.